**Q: We reanalyze mouse data from GEO, and I recall that the bio-research plugin proposes GRCm39 for mouse. Do I have that right, and where can I see the other organisms?**

A: You have it right. The GEO/SRA workflow in the nextflow-development skill of Anthropic's bio-research plugin auto-suggests a reference genome according to the study's organism, and Mus musculus maps to GRCm39. Other common mappings include GRCh38 for Homo sapiens (human), Rnor_6.0 for Rattus norvegicus (rat) and R64-1-1 for Saccharomyces cerevisiae (yeast S288C). The full organism-to-genome list is in the skill's `scripts/config/genomes.yaml` file. The suggestion is still yours to confirm: the workflow asks whether the genome reference is correct for your organism before the nf-core pipeline is run.